**Q: Back when I built agent loops myself, a slow tool call meant the agent sat idle until it returned. Is Claude Managed Agents stuck with the same limitation?**

Not with async tools turned on. In Claude Managed Agents, Anthropic's hosted agent service, async tools let the agent keep working and answer incoming messages while its tool calls are still running. Approvals get narrower too: a call waiting for someone's sign-off holds up only itself, and the rest of the agent's work continues.

The general advice is to turn async tools on. Two caveats come with that. They can add cost, and some cases are better served by leaving them off. If yours turns out to be one of those, you can switch them off.